**Retry first, then report**

You have created a bucket and roles for Enterprise Frontier Safeguards (EFS, in beta) customer-owned storage, but the Claude Console reports that Anthropic was unable to run its test. Give it a few minutes and start the test once more. Your Anthropic account team should hear about it when the same message returns again and again from **Test setup**.